Permanent deletion is possible for a project or design system that came to Claude from standalone Claude Design, or is moving now: if the organization's retention period covers artifacts and no one opens the item for that long, it can be removed for good. Organizations with the HIPAA-ready configuration must keep protected health information (PHI) out of these moved items, because their business associate agreement (BAA) doesn't cover them. The move stems from the closure of the standalone product on December 14, 2026. Anyone with projects still unmoved uses the Artifacts page in Claude to move them or download them.